Confluence, Guru and Coda are the alternatives named for a knowledge base in Anthropic's product-management plugin, alongside Notion, which is the included MCP server for that category. Whichever knowledge base the user connects, the plugin's files in the knowledge-work-plugins repository refer to it with the category placeholder `~~knowledge base`.